When a call to the Claude Enterprise Spend Limits API fails and support needs to be involved, quote the identifier found in the response body, `request_id`. The error itself has the standard shape used for Claude API errors. Separately, every call to this API has to state the API version it targets, whichever of the endpoints it goes to. That is done with the `anthropic-version` header.